**`would be named as a tool of one of the organization's servers`**

In a Claude Code mod, `$.tool.register` can throw an error containing this text, which comes from the built-in guard that can refuse a mod's calls. One cause, not necessarily the only one, is a plugin name that matches the name of one of your organization's MCP servers or plugins. Rename the plugin, then update any hooks that match the tool's old full name. If the error persists, ask an administrator whether `managed-mcp.json` is readable and valid.